The team behind a travel itinerary planner moves its chat window to Claude Sonnet 5.6. Testers file a bug: after they ask for a ten-day route, the reasoning panel sits blank for a while, then fills with text, and only then does the itinerary start typing out.

The sequence is expected for a streamed request with `display: "summarized"`, the setting that returns a summary of Claude's thinking. Claude Sonnet 5.6 and Claude Opus 5.6 hold each block's summary until its reasoning is over. The stream therefore has a stretch with no text, and the summary follows in `thinking_delta` events, the events that carry a thinking block's text. Only the summary is delayed. Everything else in the response streams normally, and that includes progress updates. The team can close the bug and design the panel so that an empty period at the start looks intentional.